**Change request assessment: turning off Security posture in claude.ai**

*Proposed change:* turn off Security posture for the organization.
*Requester's expectation:* existing attestations disappear with it.
*Assessment:* the expectation is incorrect.

An attestation records how the organization stands on a security control. Anthropic stores it as fields (the structured data) and a comment (the written answer saved with it).

**Effect on stored data.** None. Fields and comments are kept when Security posture is turned off, and equally when it is not available to the organization.

**Effect on access.** While it is off or unavailable, no one can see or clear attestations or comments on the Security posture page.

**What does end storage.** Someone clears the attestation, or Anthropic deletes it along with the organization. Waiting does not work: attestations that reach their end date or end automatically keep both parts.

**If removal is the goal, clear before turning off.** Three cautions apply:

- An error during clearing or replacing might leave the comment stored.
- If data-handling settings that block comments now apply, an attestation made before those settings might have a hidden comment. Clearing deletes it, and attesting again can delete it if the save is not refused. Contact the Anthropic account team first if that comment might be needed.
- The Activity Feed can hold a separate record of who attested. It never includes the comment, and it is not deleted by clearing or replacing the attestation, deleting the attesting account, or deleting the organization.

*Recommendation:* return the request so the requester can state whether the aim is to stop using the page or to clear attestations, since these are different actions.